**Q: Our marketplace is declared inline in a settings file, and Claude Code now refuses its name as imitating an official one. Remove first, or rename first?**

Rename first. For a plugin marketplace declared inline in a settings file, the refusal message, `Claude Code refuses the marketplace name "<name>"`, tells you to rename its entry before you remove the old name. In Claude Code v2.1.292 or later, the message lists the steps. You can see it in `claude plugin list` or `/plugin`, where the named refusal requires v2.1.282 or later. Be aware that removing a marketplace also uninstalls its plugins and deletes their data, options, and secrets where Claude Code can.